Filing, sending and executing require explicit confirmation, and privilege markers are set conservatively so that nothing is waived by accident: these are safeguards claimed by the README of Anthropic's regulatory-legal plugin in claude-for-legal. They follow from how that README divides the work. Reading documents, applying the user's playbook, finding issues and drafting the memo fall to the plugin, and reviewing, verifying and deciding fall to a lawyer. Whatever regulatory-legal produces is described there as a cited, flagged and gated draft for an attorney, and never as a legal conclusion.